**Handling user input that arrives during a tool loop**

A user adds a comment while Claude's agentic loop is busy, and you want it absorbed into the ongoing task, not treated as a new request. The right placement in the Claude Messages API depends on the model. For Claude Sonnet 5.5 and Claude Haiku 5.5, the words go in the `user` message that returns tool output, as a `text` block following its last `tool_result`. For other supported models, Claude Opus 5.6 included, relay them after the next tool result in a `role: "system"` entry, which is a mid-conversation system message.